**Log the whole message when a tool type is refused**

Truncating Claude API error text in logs can cut off the most useful part of a tool rejection. If the chosen model doesn't support an Anthropic-defined tool type in the request, the response is a 400 `invalid_request_error` that begins with the model and the refused type. For Claude Opus 5.5 on the Claude API with one computer use tool version, it starts:

```text
'claude-opus-5-5' does not support tool types: computer_20251124.
```

The valid alternatives appear later in the same message, introduced by the phrase `Did you mean one of`.